Local setup of the Slack bridge for Claude Managed Agents in anthropics/claude-quickstarts involves no pasting of agent or environment IDs into `.env`. That file, created with `cp .env.example .env`, is for the Slack secrets and, optionally, a `BASE_URL` holding the public URL from `ngrok http 3000` so that both full webhook URLs appear in the startup log. The two IDs come from `claude-lock.json`, read when the bridge starts. After `ant auth login` (or an exported `ANTHROPIC_API_KEY`), the command that creates both resources and writes that lockfile is `ant apply agents environments`.